**Chat, Voice, Web Search, and Research under the BAA**

Chat, Voice, Web Search, and Research in Claude Enterprise are each covered as Eligible Services under Anthropic's Business Associate Agreement (BAA). The coverage applies under versions of the BAA accepted after 12/2/25. It also depends on the organization's Primary Owner having activated HIPAA compliance and accepted the BAA, since standard Claude Enterprise plans have no BAA coverage without that action.